A platform engineer at an insurance software vendor plans to switch how her organization hands out centrally managed Claude Code settings and, at the same moment, reorder the groups of members involved. She does not want a window in which one change has landed and the other has not.

The Claude API's beta Organization endpoints hold both pieces in the Claude Code managed settings configuration: the organization's managed settings mode and its RBAC Group order. RBAC Groups are groups that the organization's members belong to.

```
GET  /v1/organizations/claude_code/managed_settings/configuration
POST /v1/organizations/claude_code/managed_settings/configuration
```

She begins with `GET`, which retrieves the current mode and RBAC Group order. `POST` changes the mode, the RBAC Group order, or both in one atomic write. By sending both changes in a single request, she has them written together.